**We just went from Start to Build on the Claude API. How much more monthly headroom is that, and where can I confirm it?**

It doubles. The Start usage tier caps an organization's Claude API spending at $500 USD per calendar month, and the Build tier caps it at $1,000 USD. The cap is the most the organization can spend on the API in that month; once it's reached, usage pauses until 00:00 UTC on the first day of the next month unless you request a higher limit sooner.

To confirm the figure, open Spend limits in the Claude Console at `platform.claude.com/spending/spend-limits`. That page shows your organization's monthly spend cap and also lets you set a limit of your own.